Working from a folder of data, not just chat attachments, requires running Claude Science code outside Anthropic's cloud, since the cloud option sees attached files only. Your own computer gives Claude the folders you add plus attachments. A server, lab machine, or cluster gives it the folders you name plus attachments. If that machine is a Mac connected through remote control (the recommended way to connect a machine, by running one command on it), files attached to the chat can't be used, and Claude works from the named folders.